A `404` that arrives the second time a script removes a Claude Tag Bundle from a Slack channel is the expected result of repeating a detach. Running the attach twice ends differently: no duplicate is created, and the response is `200` with the Bundle target (the attachment record) that already exists. The beta Claude Tag API for Claude Enterprise organizations allows at most one attachment per Bundle and channel or workspace.